A pending Legacy zero data retention (Legacy ZDR) copy to a new internal organization for staff use of Claude stops if you do any of these there: set up Enterprise Frontier Safeguards (EFS, in beta), set up a customer-managed key, or turn off Anthropic Human Review. To see whether it's done, switch to that organization in the Claude Console and reload https://platform.claude.com/data-controls/retention. **Legacy ZDR** replaces **Anthropic managed** under **Policy for new workspaces** once it's on. Ask your Anthropic account team if it doesn't turn on.